A small company sells a research assistant for home gardeners, and it regards the agent's instructions and notes as the heart of the product. Its developer is moving the agent setup into Terraform and asks which of that material will be copied into Terraform's own records.

For Managed Agents resources handled by the Anthropic Terraform provider, which is in beta, Terraform state holds four kinds of material:

* Agents' system prompts.
* Schemas of custom tools.
* Memory content.
* Skill files written directly in the configuration through the `content` argument.

State keeps configured values as plain text, and plan output shows the same values. A skill file supplied through `source`, a path on disk, is recorded only as a hash. Vault credential secrets and a deployment's GitHub repository token are write-only and never reach state. The gardening prompts and Terraform-managed memory content, however, will be readable by anyone with state access.